The Anthropic Economic Index of September 2025 found that 40 percent of employees in the U.S. reported using AI at work. The comparable figure for 2023 was 20 percent, so the reported share had doubled over that period. Both percentages reflect what employees said about their own use of AI on the job, and the finding applies to the U.S.